An engineer who opens Claude Code dozens of times a day notices the pause before the interface first appears. His teammate has a different complaint: she resumes very long, already compacted sessions through Claude Desktop and finds the wait tiresome.

Claude Code 2.1.281 improved both. Interactive startup got faster because three jobs no longer run before the first frame: git reads, startup telemetry, and the Bedrock/Vertex model-upgrade checks. That addresses the engineer's pause. For his teammate, the release improved the time to resume very long sessions that have been compacted. The gain is most noticeable through the Agent SDK and Claude Desktop, which is how she opens her sessions.